**Our Claude support service feels slow and makes API calls we probably don't need. Anything to add at the service level?**

Consider caching. When you deploy a Claude customer support chatbot for real-time use, you wrap your code in an HTTP service, for example with Flask or FastAPI, that takes user input and returns Claude's response. Implementing caching in that service can help in two ways: it can improve response times, and it can reduce unnecessary API calls. Both match the problems you describe. Caching is one of three characteristics this service could have. The other two are Server-Sent Events (SSE), which stream responses from server to client in real time, and context retention, which maintains the conversation when a user leaves and returns.